**Scope of "Refusals and fallback with Resumable Messages"**

"Refusals and fallback with Resumable Messages" is the set of Claude API rules for requests that enable the Resumable Messages beta (header `resumption-2026-10-08`). It covers two situations. One is a response that ends in a `refusal` stop. The other is a request that uses server-side fallback, where another model steps in after a refusal. These rules take precedence: wherever the general "Refusals and fallback" guidance says something different, a request with Resumable Messages follows the Resumable Messages version.